**What shape is the response when I list RBAC Groups?**

*I'm writing types for a small client before I've made a real call. Does the Claude API hand back a bare array of groups, or is it wrapped in something?*

It is wrapped in an object. List RBAC Groups (`GET /v1/organizations/rbac_groups`), a beta Claude API endpoint open only to Claude Enterprise organizations, returns three fields at the top level:

- `data` holds the groups themselves, as an array of `BetaRBACGroup` objects.
- `has_more` is a boolean that says whether more results exist in the requested page direction.
- `next_page` is a string or null, and it carries the token for fetching the next page.

Declare `next_page` as nullable in your types, and read the groups from `data` instead of from the root of the response.